**Decision guide: a single call, parallelization or orchestrator-workers**

A Claude Cookbook recipe dated December 19, 2024 describes orchestrator-workers, a workflow in which one orchestrator LLM splits a task into subtasks and worker LLMs complete them. The questions below help decide whether a project needs it.

**Does the task have one simple output?** If so, leave the pattern out. An orchestrator and workers would add complexity with nothing gained.

**Is latency critical?** The workflow makes multiple LLM calls, and they add overhead. Where response time matters most, this pattern is the wrong choice.

**Can the subtasks be listed in advance?** When they are predictable and can be pre-defined, use simpler parallelization, meaning a fixed set of subtasks written by the developer. Its limitation is that hardcoded branches generate identical kinds of variation regardless of context, which is acceptable only when those variations are always the right ones.

**Do the best subtasks change with the input?** This is the case orchestrator-workers was designed for: you need multiple perspectives but cannot predict which will be most valuable, and you would otherwise be prompting manually again and again. The orchestrator chooses the subtasks at runtime after reading the particular request, so nothing is pre-defined. That flexibility is the main difference from parallelization.

Choose orchestrator-workers for a complex task when:

- it calls for several distinct approaches or perspectives;
- the optimal subtasks depend on the specific input;
- different strategies or styles have to be compared.